**Getting MCP tunnel setup to run without `helm upgrade`**

After the stored domain is removed from a Claude Enterprise MCP tunnel on Kubernetes, the setup component has to run straight away, since new pods can't start before it passes. Plain Helm installs do that through `helm upgrade` with `--set setup.force=true`. One deployment tool takes a different route and uses neither the command nor the value. That tool is Argo CD, where the step is a full sync with no `setup.force`. If setup fails, correct the error and sync again.